**Example settings in the anthropics/claude-code repository**

The anthropics/claude-code repository on GitHub includes starter settings configurations for Claude Code, written for common deployment scenarios. They're in the `examples/settings` directory, at https://github.com/anthropics/claude-code/tree/main/examples/settings. Treat each configuration as a starting point and adjust it to fit what you need before you rely on it.